After a secrets rotation, a furniture maker's Claude Enterprise security report stops working, and its error handler prints only "access problem". The developer cannot tell whether to replace the key or change what it may read.

The Compliance API's Security posture endpoint separates those cases by status:

- **401 `authentication_error`**: the key is missing, not recognized, or neither a Compliance Access Key nor an Admin API key. Send a valid Compliance Access Key in the `x-api-key` header.
- **403 `permission_error`**: the key may not call this endpoint, usually because it holds neither `read:compliance_org_data` nor `read:org_audit`. Use a key with either scope.

One trap is a replacement key created with `read:compliance_user_data` alone, which gets a 403 here. The developer splits the handler so that each status prints its own fix.